Going from one message per request to a batch per request changes the token limit in Anthropic's Python moderation examples for Claude. The single-message function `moderate_message_with_definitions` allows 200 tokens, while the batch version allows 2048 so that it can handle batches. Lower cost is the reason for using a Haiku model. In the batch call, with `assessment_prompt` holding the moderation prompt, those two decisions appear as the `max_tokens` and `model` arguments:

```python
client.messages.create(
    model="claude-haiku-4-5-20251001",
    max_tokens=2048,
    messages=[{"role": "user", "content": assessment_prompt}],
)
```